Sample sizes and methodology are included with answers from one plugin for Claude, according to its marketplace page, which says: "Every answer is grounded in real survey data." The page ties this to two benefits for teams, namely faster decisions and more value from data and research they already trust. These are claims made in the Claude Marketplace listing for Morning Consult.